`mcp-tunnel` is the name of a Kubernetes Secret as well as the namespace and Helm release used in the install commands for a Claude Enterprise MCP tunnel. On installs that use the **Setup token** or **Your own CA** certificate option, this Secret contains the key of the certificate authority (CA), and that key renews the server certificate for the stack's proxy. Never delete it on those installs. Anyone who can read the namespace's Secrets can read the CA key.